Each time her Claude Code plugin's script runs, Amara, a mobile app developer, wants it to remember how many rounds have happened so far. The parsing reference in the plugin-settings skill of Anthropic's plugin-dev toolkit shows this with an iteration counter stored as the `iteration:` field of a `.claude/plugin-name.local.md` settings file. In the code, `$FILE` is the file's path and `$FRONTMATTER` holds the YAML lines between its `---` markers.

```bash
CURRENT=$(echo "$FRONTMATTER" | grep '^iteration:' | sed 's/iteration: *//')
NEXT=$((CURRENT + 1))

TEMP_FILE="${FILE}.tmp.$$"
sed "s/^iteration: .*/iteration: $NEXT/" "$FILE" > "$TEMP_FILE"
mv "$TEMP_FILE" "$FILE"
```

`grep` and `sed` read the current count, and shell arithmetic adds one. The second `sed` rewrites the `iteration:` line into a temp file, which `mv` then moves over the original. The reference says always to update these files by temp file and atomic move to prevent corruption.